# Deny rules for skills synced from claude.ai

`Skill(anthropic-skills:deploy)` is a Claude Code `deny` rule that names a skill synced from claude.ai. Beyond the name written in it, the rule also blocks that skill when Claude Desktop delivers it to a session as a plugin. The reverse holds as well: `Skill(deploy:deploy)`, which uses the plugin form of a synced skill's name, also blocks the synced skill.